**Core Maintainer review of MCP charters**

A Core Maintainer of the Model Context Protocol (MCP) reviews the pull request that submits a charter for a working group or interest group. The review takes place as outlined in the "Amending or retiring a group" requirements. The pull request under review contains the charter file, a navigation entry in `docs/docs.json` and a line under "Current groups" in the `modelcontextprotocol/modelcontextprotocol` repository.